"Which workspace do I fill in here?" a bike-share company's platform engineer wonders. His raw HTTP tool reaches Claude Models on Google Cloud (Anthropic managed), the Claude API run by Anthropic behind a Google Cloud project, and the next call concerns the whole Anthropic organization.

No workspace belongs in that URL. Three families of routes work without a workspace ID:

* Organization-level routes under `/v1/organizations/`
* User profile routes under `/v1/user_profiles`
* Routes under `/v1/compliance/`

For these, the segment `claudeOrganization` takes the place of `workspaces/{workspace}`:

```text
https://claude.googleapis.com/v1/projects/{project}/locations/global/claudeOrganization/invoke
```

He appends the Claude API path to it, as in `.../claudeOrganization/invoke/v1/user_profiles`. Other endpoints, such as the Messages API, keep using the base URL that names a workspace, so his tool needs both addresses.